# Questions and answers: who can sign in to the Claude apps gateway

**How do I limit sign-in to my company's email domains?**
List them in the optional `oidc.allowed_email_domains` field of `gateway.yaml`. The Claude apps gateway then rejects any id_token (the identity token that the provider issues at sign-in) whose email falls outside those domains, ignoring case. It serves as defense-in-depth against a misconfigured multi-tenant identity provider (IdP).

**Does leaving that field out admit unverified emails?**
An id_token with `email_verified` explicitly set to `false` is rejected whether or not domains are configured.

**What if my IdP puts the email in another claim?**
Set `email_claim`, which defaults to `email`. ADFS is one IdP that emits `upn` instead. The field takes a flat key, a JSON Pointer, or a list of fallback keys, in which case the first key present in the token is used.

**Can I narrow access to certain teams?**
`allowed_groups` admits only members of the listed IdP groups, provided the IdP emits groups. Unlike the domain check, this match is exact and case-sensitive. For a nested group, either list it by name or have the IdP emit flattened membership.

```yaml
oidc:
  allowed_email_domains: [example.com]
  allowed_groups: [platform-eng]
  email_claim: [email, upn]
```

**What does group gating need on Google Workspace?**
It needs a `google_groups` block with two values, and groups written as email addresses. `service_account_json_path` points to a service-account key file that has domain-wide delegation on `https://www.googleapis.com/auth/admin.directory.group.readonly`. `admin_email` names the Workspace administrator whom the service account impersonates, because the Directory API requires a real admin subject.